**Checking which clients an admin tool can serve**

Tomás is a freelance consultant who builds small admin tools for clients that use Claude. One tool tidies the labels on permission groups, and he is about to offer it to three new customers. Before quoting, he needs to know whether it will run for all of them.

His tool relies on the RBAC Groups API in the Claude API, part of the beta organization API, where RBAC stands for role-based access control. That API, including the Update RBAC Group endpoint (`POST /v1/organizations/rbac_groups/{rbac_group_id}`) that renames a group, is available to Claude Enterprise organizations only.

Tomás therefore asks each customer whether their organization is a Claude Enterprise organization, and offers the tool only where the answer is yes. Even for those customers, he notes that groups provisioned by an identity provider (source type `"scim"`) cannot be modified via the API.